A product manager must choose between attaching a smart assistant to her company's existing screens and redesigning the whole process. Brex faced that choice for spend management and, according to Anthropic's case study, decided to rebuild its platform with AI at its core, using Claude. Tim Foster, Engineering Manager at Brex, said the team had spent "the past several months fundamentally reimagining the entire spend management stack." Instead of making incremental improvements, they looked at every touchpoint: the employee submitting expenses, the manager approving them, the finance team auditing them, and overall process optimization. Foster framed the guiding question as how to rebuild each experience from the ground up with AI at the core, "rather than simply adding AI features to our existing workflows."